Fixing the test, clarifying the spec, or closing the issue with a rationale settles most disputes over Model Context Protocol (MCP) conformance tests, all through ordinary issue triage. Sometimes the two sides cannot agree on the meaning of the specification. Either may then ask for a ruling alone, but asking together is preferred because the goal is resolving ambiguity. SEP-2484, created 2026-03-27, sends these cases to the Core Maintainers, and opens that route to a sponsor when a scenario PR is held up for non-technical reasons.